**Q: Our script runs `/code-review` through `claude -p` on Claude Opus 5.5 at `high` effort. I thought nits were filtered out, but a few still come through. How can I tell why?**

Check the finding's `category`. Below `max` effort on Fable models and Claude Opus 5.5 or later, Claude Code hides nits (minor issues) and pre-existing bugs by default, and this has applied to `claude -p` since v2.1.347. There is an exception: a nit or pre-existing bug still appears when Claude marks it as a security problem or a violation of `REVIEW.md`. In a `claude -p` run with text or JSON output, Claude labels these findings in the reply text with a `category` of `security` or `review-md`, which tells you which exception let each one through.